After prototyping on the Claude API with Claude Mythos 5.1, a brewery's developer plans to move his project to Claude Platform on AWS. The project has Claude read a desktop inventory program off the screen and update stock counts with clicks and keystrokes.

That capability is the computer use tool, and the move calls for a different model, because Claude Platform on AWS lists no Claude Mythos model for it. Through the Messages API there, the tool is available for Claude Fable 5.2, Fable 5.1, Fable 5, Opus 5.6, Opus 5.5, Opus 5, Opus 4.8, Sonnet 5.6, Sonnet 5.5, Sonnet 5 and Haiku 5.5.

Five more models have it in beta on that platform: Claude Opus 4.7, Opus 4.6, Opus 4.5, Sonnet 4.6 and Haiku 4.5. Those require a beta header, so the developer avoids one by choosing from the first group, for example Claude Fable 5.1.